**Adding a document to every index with one call**

Hybrid search for retrieval-augmented generation (RAG) keeps several indexes, and one method call can deliver a document to all of them. The Python below saves however many indexes are passed in as `self._indexes`, then forwards each new document to every index's own `add_document`:

```python
def __init__(self, *indexes):
    self._indexes = list(indexes)

def add_document(self, document):
    for index in self._indexes:
        index.add_document(document)
```

These two methods belong to the `Retriever` class taught in Claude Academy's "Claude with Amazon Bedrock" course.